**Checking what an upload pipeline really sends to Claude**

A screenshot that is saved, re-encoded by an upload step and encoded once more before the API call has been through multiple compression passes. Each pass can add artifacts, and those artifacts can degrade how Claude Sonnet 5.6 or another Claude model reads the image, with text suffering under heavy JPEG settings. The check is to look at the final image actually submitted. The technique at issue is lossy compression (JPEG or lossy WebP), which developers use with Claude vision because shrinking a request can cut latency.